**Last month we abandoned a new certificate authority on our Claude Enterprise MCP tunnel and returned to the previous one. It's history now, so it doesn't belong on the expected list for a leak check, right?**

It may still belong there. What matters is whether a proxy might still serve a certificate from the new certificate authority (CA). If you went back to the old CA and any proxy, including one on an added host, might be serving a certificate from the new one, add the new CA's fingerprint to the list.

The Owner compares that list with **Certificates** on the tunnel's page, and requests fail immediately on any install that still uses a CA once it is revoked.